**Testing ads as separate bets: the ad-manager skill's method**

Anthropic's Small Business plugin, kept in the anthropics/knowledge-work-plugins repository on GitHub, includes a skill called ad-manager. One of its reference files, `reference/ad_copy.md`, covers writing ads that sound like the business owner and handing visuals off to Canva. Before any drafting, it directs Claude to read the shared voice profile. The reasoning is local: the owner's name is on the ad and the owner's neighbors will see it. The file holds that generic ad-speak in a local market is worse than no ad.

For each ad slot the skill calls for three drafts, known as variants. Every variant tests one thing, and Claude is told to state what that thing is. Variant A tests the offer, meaning what is being promised. Variant B tests the angle, which is the reason to care and usually a different pain. Variant C tests the format, such as a question versus a statement, or short versus specific.

The variants are meant to be far apart. In the file's words, "Three headlines that differ by a word teach nothing after USD 600 of spend." An owner who wants a single ad gets a single ad, along with a statement of which bet it is making.

Judgment waits for enough data. The skill checks results against minimum volumes set in its `diagnostics.md` file: 1,000 impressions and 15 results per variant before a winner is named. Claude is then supposed to report what the winner taught for the next round, not only which variant came out ahead.